**Computer use: when it fits**

Computer use is one of the tools that Anthropic provides for agents built on the Messages API, alongside others such as code execution and web search. It comes with a specific recommendation about scope: keep computer use for software that has no other way in. If Claude can reach a piece of software by some other route, the agent should take that route and leave computer use out of the job.